The binder-gauntlet back-tests page in Anthropic's anthropics/life-sciences repository makes no pharmacokinetic prediction for miniprotein designs. Its stated reason is that pharmacokinetics at this size is set by format, not sequence. An unmodified protein this small is filtered by the kidney within hours, the page says, and half-life comes from an Fc (an antibody constant region), an albumin binder or a polymer.